An outside vendor watches a ferry operator's logs around the clock. The ferry company's developer wants that vendor to hear about it whenever Claude gives up on calling the prompt-vetting server, and he would rather not build a separate alerting service.

The vetting runs on Inference hooks, a Claude Enterprise feature, whose circuit breaker stops enforcement after sustained failures of the AI security server. Each trip is written to the organization's Activity Feed under this activity name:

```
inference_hooks_circuit_breaker_tripped
```

If the vendor's SIEM ingests the feed, a rule matching that name is all the alerting needed. Two details shape the rule. The feed gets a single activity for each trip, however many requests were affected. And trips are recorded only when the Compliance API is enabled for the organization, so he should confirm that first.